**All the grader gives back is a one-word status, right? I was going to write my own canned messages for each verdict in Claude Managed Agents.**

There is more than the status. When the grader finishes scoring an iteration of an outcome in Managed Agents (beta), the `span.outcome_evaluation_end` event pairs `result` with `explanation`, a text field that accounts for the verdict. The event also has its own `id` and a `processed_at` timestamp. Here are those fields from a passing round:

```json
{
  "id": "sevt_01jkl...",
  "result": "satisfied",
  "explanation": "All 12 criteria met: revenue projections use 5 years of historical data, ...",
  "processed_at": "2026-03-25T14:03:00Z"
}
```

You can show `explanation` to users in place of canned text, and drive program logic from `result`.